# Decision Guide: Which Rung Supplies Machine Hours in quote-build?

In the Claude for Manufacturing plugin, the quote-build skill takes machine hours per operation from a labelled ladder: current routing, then closed-job actuals, then the confirmed design (rung 3), then first principles (rung 4). The questions below show where a line lands when data is missing.

**Are routings and actuals both missing?** The ladder begins at rung 3. If there is also no confirmed geometry estimate, it begins at rung 4. Both missing tabs are named either way.

**Does the line lack a geometry estimate?** Rung 3 does not exist for that line. Claude is told to state that the design step did not run and to give the reason. The ladder then works with whatever remains, and in Chain 1 (RFQ to quote) it does so after Gate 3, where the estimator confirms the design, tolerance reading and operation list.

**Is Autodesk Fusion, or its Manufacturing workspace, unavailable?** Of the two estimating routes, the CAM path and the feature path, only the feature path is used. The internal cost-basis sheet records this, and no toolpath check is claimed.

**Is plant cutting data missing?** The CAM path runs on library feeds, labelled `fusion_default`, at rung 4. The feature path is unable to time a cut, so that operation is rung 4.

**Does the Plant context hold no machining data?** There are no plant values for setup or tool changes and no cell map. The variance threshold becomes 15%, printed as "default threshold, not plant-set".